**Why a self-hosted managed agent's tool calls run one after another (Python)**

When the Anthropic Python SDK runs a managed agent's tools against a self-hosted environment, it executes a single call at a time unless told otherwise. A session with several threads can have calls from different threads executing at once, provided your tools tolerate being invoked concurrently. Check that first, then enable it in the beta runner by passing a higher number for `max_concurrent_calls`, or `max_concurrent_calls=None` for no cap.